**Error codes of Create External Key**

`user_profile_not_found` and `sandbox_egress_restricted` are the two error codes specific to Create External Key, the beta Claude API endpoint `POST /v1/organizations/external_keys`. The first arrives with HTTP status 400 and the second with HTTP status 403. Each is delivered as the value of `error.details.error_code` in the response body. The endpoint can also return the general HTTP errors that any method can.